**Citations as an excluded option for schema requests**

Citations, the Claude API feature that places citation blocks among the text of a response, can't be enabled in a request that sets `output_config.format`. That field turns on JSON outputs, which hold Claude's answer to a JSON schema. When both appear in one request, the API rejects it with a 400 error. The conflict is structural: citations depend on interleaving citation blocks with text, and strict JSON schema constraints conflict with that arrangement.